# Troubleshooting: No Telemetry From Code Tab Sessions in Claude Desktop

**Symptom.** An administrator filled in the OpenTelemetry form under **Monitoring** in the admin console's Data and privacy settings (https://claude.ai/admin-settings/data-privacy-controls). Data from Cowork, the part of Claude Desktop that handles longer agentic work, reaches the collector. Nothing arrives from sessions in the Code tab.

**Cause.** That form covers Cowork sessions and nothing else. It works for Cowork through the desktop app itself: in a Cowork session on the user's machine, the app hands the collector to Claude Code as `OTEL_*` environment variables. Claude Code in such a session never fetches admin-console settings, so this handoff is the reason the form has an effect there. Code tab sessions are outside the form's scope.

**Fix.** Put `CLAUDE_CODE_ENABLE_TELEMETRY` and the `OTEL_*` variables into the `env` block of the organization's Claude Code managed settings. Managed settings apply to Claude Code sessions in Desktop and override project and user settings. Unless a key has its own delivery rule, they can be placed in the managed settings file or pushed remotely through the admin console.

**If only some sessions report.** Local, cloud and SSH sessions each get managed settings from different sources, so check each kind:

- A local session applies a managed settings file deployed to disk. Settings pushed from the admin console also reach it on Anthropic's API with an eligible login, and Claude Code then ignores most of the on-disk file by default.
- A cloud session on an Anthropic-managed VM receives server-managed settings, and files deployed to devices don't reach it.
- An SSH session reads the managed settings file on the remote host, unless a higher-ranked source takes priority.